Marisol advises a family whose private fund holdings sit on one set of systems and whose stocks and bonds sit on another. Their review is on Thursday, and she wants one document that shows both. The alts-brief skill in Anthropic's Claude for Financial Advisors plugin (GitHub repository anthropics/claude-for-financial-advisors) is built for this. It prepares a meeting-ready brief on alternative investments ("alts") for a client, household, IRA, trust or named account before a review. The brief covers what is on platform, how those holdings track against the client's goals, and what needs attention. It places all of this beside the liquid book, so Marisol sees the whole household instead of the alts sleeve in isolation. She starts it in Claude Cowork by typing "/alts-brief" and giving the family's name.